Ski resorts pay for their own Claude usage in a snow-report generator. Its token job reads the clock after parsing the renewal response and adds the lifetimes to that reading, which puts the stored expiry times later than they should be.

For Linked billing, in the Claude Platform OAuth beta, expiry times count from when the refresh was sent. The access token expires at send time plus `expires_in`, and the refresh token at send time plus `refresh_token_expires_in`. In Python, the clock is read before the POST to `https://auth.claude.com/v1/oauth/token`:

```python
issued_at = int(time.time())
response = httpx2.post(TOKEN_URL, json=request, timeout=REQUEST_TIMEOUT)
body = response.json()
expires_at = issued_at + body["expires_in"]
refresh_expires_at = issued_at + body["refresh_token_expires_in"]
```

Error handling is left out here. Both results are Unix seconds, and the job stores them with the resort's new tokens.